**Q: I'm new to seaborn. My data is one long table with a row per record. How does Claude's data plugin turn that into a heatmap?**

The data-visualization skill in Anthropic's Data Analyst plugin (GitHub repository anthropics/knowledge-work-plugins) does it in two steps. It first reshapes the table with `pivot_table`, so one column supplies the rows, another supplies the columns, and the metric is summed in each cell. Then it passes that grid to seaborn (imported as `sns`) on a 10×8 figure:

```python
fig, ax = plt.subplots(figsize=(10, 8))

pivot = df.pivot_table(index='row_dim', columns='col_dim', values='metric', aggfunc='sum')

sns.heatmap(pivot, annot=True, fmt=',.0f', cmap='YlOrRd',
            linewidths=0.5, ax=ax, cbar_kws={'label': 'Metric Value'})
```

With `annot=True` and `fmt=',.0f'`, each cell shows its value as a comma-separated whole number. The colormap is `YlOrRd`, and the color bar is labeled "Metric Value".